**Risk assessment: is cache keep-alive worth its failure modes on Claude Fable models?**

Keep-alive on the Claude API means refreshing the 5-minute prompt cache with repeated `max_tokens: 0` requests on an unchanged prefix. The alternative for paused sessions is the 1-hour cache. This assessment weighs the measured saving against what a lost request costs.

**The upside.** Anthropic's per-session means on a 20-issue triage job, in USD, listed as 5-minute / 1-hour / keep-alive:

| Schedule | Claude Fable 5.1 (August 26, 2026) | Claude Fable 5.2 at `high` effort |
| --- | --- | --- |
| No pauses | $2.42 / $3.09 / $2.29 | $2.18 / $2.66 / $2.23 |
| 10% of turns paused 6 minutes | $4.50 / $2.96 / $2.36 | $4.16 / $2.82 / $2.29 |
| Every turn paused 6 minutes | $22.89 / $3.01 / $2.62 | $20.36 / $2.61 / $2.50 |

Keep-alive undercut the 1-hour cache in every row, though by only $0.11 USD in the last Claude Fable 5.2 row.

**Risk 1: rate-limit refusals.** During the Claude Fable 5.1 test with 45-minute pauses, three sessions sent each keep-alive only once and lost some to rate limits. Anthropic left them out of the mean and reported six further sessions that repeated any refused keep-alive within two seconds.

**Risk 2: client timeouts.** The Claude Fable 5.2 test client gave a keep-alive 30 seconds and did not retry. It stopped waiting on 3 of 886 requests, all in the 45-minute cells. Every one of those losses let the cache expire, so the following keep-alive paid to write the prefix again. Adding the two affected sessions lifted the 45-minute keep-alive mean to $0.73 USD per 5-issue session, $0.20 USD more than the 1-hour cache.

**Finding.** Both loss types appeared in the 45-minute schedule. A client that adopts keep-alive should resend refused requests promptly and watch for abandoned ones.